Graph Maker is a plugin listed in the Claude marketplace on claude.com, and its maker is Pagespool. The listing describes its job in one phrase: "Turn your numbers into a graph." A user supplies figures, and the plugin presents them as lines over time, as bars that compare amounts, or as stacked bars. The page at claude.com/marketplace/plugins/graph-maker carries an "Add to Claude" link.